# Design Note: Credentials for a Sign-Out Tool

**Context.** An internal tool will let support staff in a Claude Enterprise organization sign members out of Claude through the Claude Admin API's Sign Out User endpoint (`POST /v1/organizations/users/{user_id}/sign_out`, in beta). The credential behind the tool determines whom it can reach.

**Choice: an API key with `write:members`.** In a Claude Enterprise organization, an API key needs this scope to call the endpoint at all, and gets `403` without it. Such a key can also sign out owners and members with owner permissions, the people for whom an API key or token that is not allowed receives `403` with `cannot_sign_out_owner`.

**Why not an OAuth token.** An OAuth token can be refused with `403` and `cannot_sign_out_privileged_member` when the target is a membership admin, or a member whose roles grant owner, user management, or identity and access management.

**The person behind the credential matters.** A key or token belongs to a user. If that user is not allowed to sign out membership admins, a request aimed at one returns `403` with `cannot_sign_out_membership_admin`. The tool should show this refusal to the operator as it is.

**Targets to exclude up front.** Two members are out of reach, and both refusals use status `400`:

| Target | Code |
|---|---|
| The organization's primary owner | `cannot_sign_out_primary_owner` |
| The user the key or token belongs to | `cannot_sign_out_self` |

The primary owner limit is absolute: no API key or token lifts it, including one with `write:members`.